`GET` and `POST` on `/v1/organizations/federation_rules/{rule_id}` are the two Claude Admin API operations for an individual Workload Identity Federation (WIF) federation rule: the first reads it and the second updates it. The `{rule_id}` segment is the rule's `fdrl_...` ID. Both need an `org:admin` OAuth token, since Admin API keys are not accepted here. An OAuth caller can modify a rule only when its `oauth_scope` is `workspace:developer` or `workspace:inference`.